**Is `managed-agents-2026-04-01` a model name? I keep seeing it next to Claude Managed Agents and can't place it.**

It's a beta header, not a model. On Claude Platform, beta headers are how you get access to experimental features and new model capabilities before they become part of the standard API.

This particular one is the header that Claude Managed Agents requires, including for its permission policies, which control which tool calls can run. Model names look different, for example `claude-opus-5-6`, and go in the `model` parameter when you create an agent. So you choose a model for the agent and, separately, use the beta header to reach the Managed Agents beta.